**Server-managed settings in Claude Code**

Server-managed settings are organization policy that Claude Code retrieves remotely. Claude Code fetches them when it starts and then refreshes them every hour for the rest of the session. The organization has no endpoint infrastructure to deploy for this mechanism. To deliver server-managed settings through the claude.ai admin console, the organization needs a Claude for Teams or Enterprise plan.